**Where can I read the full list of committed Access Transparency events, independent of what the Activity Feed returns?**

Read the entry bundles of your organization's transparency log (beta), available through the Compliance API. They contain every leaf, meaning every event committed to the log, so they give you the complete set directly.

Inclusion proofs won't do this for you. Each one shows that a particular event is present at its position in the log, and it speaks only for an event you were served. A clean run of inclusion proofs does not by itself prove that the feed listed every leaf the log holds. When you compare bundles with the feed, remember that the log is written first, so an entry can briefly appear there before its event reaches the feed.